Stopping compaction from a hook has been possible since Claude Code 2.1.105. An exit code of 2 blocks it, and so does returning a JSON object whose `decision` field is `block`:

```json
{"decision":"block"}
```

The release notes for version 2.1.105 list this capability as PreCompact hook support, with the exit code and the JSON reply given as alternatives.